**Q: A secrets tool syncs our Claude Enterprise MCP tunnel's connect token into Kubernetes. I assumed every Helm rotation needs a brand-new Secret. Is that true for us too?**

No, a new Secret is for installs where you create it yourself. When a secrets tool writes the connect token, you keep the existing Secret and restart the pods, since the tunnel client reads the token at startup.

1. Have the tool write the new token, and confirm that the Secret holds it.
2. Change `tunnel.tokenVersion` in your values to any new value, then apply the change.
3. Wait until no old pod is left and each new pod is Ready, meaning connected to Anthropic.

The value of `tunnel.tokenVersion` only has to be new.